**Q: I'm new to Anthropic's initiating-coverage skill for equity research. What goes in the little financial table on the first page of the report?**

That is Table 1, the Page 1 Summary Financials, defined in Task 5 (Report Assembly) of the initiating-coverage skill in the anthropics/financial-services repository. Claude is instructed to open `[Company]_Financial_Model_[Date].xlsx`, read the `Income Statement` tab and pull six key rows: Revenue, Gross Profit, EBITDA, Net Income, EPS (earnings per share) and FCF (free cash flow). The table covers six years, three historical and three projected: 2022A, 2023A, 2024A, 2025E, 2026E and 2027E. Growth rates and margins are shown with those figures.